**Best image source for a long-running inspection agent**

*Experienced with the Claude API, first time building an agent loop with photos. It could collect dozens of images per session. Base64 or something else?*

Use Files API references. You upload each photo, receive a `file_id`, and put that ID in the image block:

```python
{"type": "image", "source": {"type": "file", "file_id": file_upload.id}}
```

Here `file_upload` is the object returned by `client.files.upload` in the Python SDK. Every request in an agent loop resends the conversation history. With base64, that history holds the complete bytes of each photo. With `file_id` references, the payload stays small however many images have accumulated.

Check your deployment target first. Amazon Bedrock and Claude Models on Google Cloud (Google managed) take only base64 image sources, so an agent running on either of them cannot use `file_id` references.